In the Claude Marketplace, which Anthropic launched on September 23, 2026, a customer can do three things. The first is to add connectors and plugins. The second is to buy agents and products, meaning Claude-powered software from other companies. The third is to scale with service partners, which are consulting partners and system integrators from the Claude Partner Network.